Before Rust code can upload a PDF to the Claude Files API and mention it in a message, it needs three names in scope, drawn from two paths in the Anthropic Rust SDK. The type describing the file to upload is brought in with `use anthropic::Upload;`. The block types for the question text and the document reference, `ContentBlockParam` and `DocumentBlockParam`, both live under `anthropic::types::messages`.

```rust
use anthropic::Upload;
use anthropic::types::messages::{ContentBlockParam, DocumentBlockParam};
```